**Q: So a prospect just announced a funding round, they're hiring, and they were in the press last week. What does the Common Room plugin's guidance make of all that?**

These are three intent signals, the 3rd-party category in the signals guide of the Common Room plugin's account-research skill. Hiring counts when it is for relevant roles, and it suggests a growing team and that budget exists. An announced funding round means new budget is likely available, and the guide's advice is to reach out with congratulations. Note the word "likely": the guide does not treat the budget as certain. Company news or a press mention is read as a good hook for outreach, giving you something timely to open with.